Airmail is a plugin listed in the Claude marketplace. Its listing describes it as a way to manage emails, calendars, contacts and more from Claude, and the work is done through Airmail's MCP server. The listing offers an "Add to Claude" link for connecting it. Once added, the plugin gives Claude a set of named tools, among them archive_messages for mail and list_calendars for calendars.